**Q: We're still restructuring our agent, but the token bill bothers me. Should I run the single-agent-loop-kit's cost step now to get savings early?**

Not yet. The upkeep step of Anthropic's single-agent-loop-kit puts the order in a heading, "Tune, then trim cost", and says to run `/claude-api cost-optimize` once the design has stopped moving. While you are still restructuring, that condition isn't met. When the design has settled, the command profiles where the tokens go and proposes savings, one change at a time. The tuning that comes first is done with `/claude-api hillclimb`, which iterates on a skill or tool description against the eval.